**Q: Machine-readable result from `claude plugin marketplace add`? Parsing the text is brittle.**

Pass `--json`. Claude Code then reports whether the add succeeded, along with its message, as a single JSON object. That object is on the last line of stdout, so have your script read the final line.

```bash
claude plugin marketplace add your-org/your-marketplace --scope project --json
```

Two conditions apply. The flag needs Claude Code v2.1.287 or later. It also does nothing in combination with `--claudeai`, the flag that adds a marketplace hosted on claude.ai by name. If all you need is pass or fail, the exit code is `0` on success and `1` on failure.